**Lab exercise: one structured outputs request, written in YAML and then in JSON**

The aim is to see that the `ant` CLI and cURL carry the same Messages API body. Both requests use structured outputs, which make Claude's reply follow a JSON schema placed in `output_config.format` with the type `json_schema`.

**Part 1.** Give `ant messages create` a YAML body through a heredoc.

```bash
ant messages create <<'YAML'
model: claude-opus-5-6
max_tokens: 1024
messages:
  - role: user
    content: "Extract the product name: My Aero kettle stopped heating."
output_config:
  format:
    type: json_schema
    schema:
      type: object
      properties:
        product: {type: string}
      required: [product]
      additionalProperties: false
YAML
```

**Part 2.** Post the same fields as JSON to the endpoint.

```bash
curl https://api.anthropic.com/v1/messages \
  -H "content-type: application/json" \
  -H "Authorization: Bearer $(ant auth print-credentials --access-token)" \
  -H "anthropic-version: 2026-10-21" \
  -d '{
    "model": "claude-opus-5-6",
    "max_tokens": 1024,
    "messages": [{"role": "user", "content": "Extract the product name: My Aero kettle stopped heating."}],
    "output_config": {"format": {"type": "json_schema", "schema": {
      "type": "object",
      "properties": {"product": {"type": "string"}},
      "required": ["product"],
      "additionalProperties": false
    }}}
  }'
```

**What to notice.** The nesting is identical in both: `output_config` holds `format`, which holds `type` and `schema`. The cURL form spells out three headers, and its bearer token is the access token from a CLI sign-in, printed by `ant auth print-credentials --access-token`. That token is for a developer who has signed in. A workload such as a CI job gets its token from Workload Identity Federation instead, and a developer who has a Developer API key can send the key in place of the token.